Reminder texts from a veterinary clinic go out through a function on the clinic's server, which an agent calls when it reviews the appointment book. The handler is three lines long: see the request, send the text, report back. The developer wonders whether every request should really be carried out on sight.

It should not. In Claude Managed Agents, a custom tool call reaches the client as an `agent.custom_tool_use` event, and that event has an `evaluated_permission` field. The field tells the client whether to run the call and send `user.custom_tool_result`.

The handler therefore gains a first step:

1. Read `evaluated_permission` on the `agent.custom_tool_use` event.
2. Send the text message only if the field indicates that the call should run.
3. After running it, post `user.custom_tool_result` to `POST /v1/sessions/{id}/events`.

The order matters here because a text that reached a pet owner cannot be recalled.